**Reaching Claude through a cloud provider**

A logistics company's infrastructure lead, Derek, has been asked whether the business can use Anthropic's Claude models through one of the big cloud providers. His teams already run their systems on such platforms, and he needs to tell the chief technology officer which providers are candidates.

Anthropic names three cloud partners for Claude: AWS, Google Cloud, and Microsoft. They are listed under "Cloud partners" on Anthropic's partners page at claude.com/partners. According to Anthropic, many of the world's leading companies access frontier Claude models on these platforms.

Derek can compare that list of three with the providers his company uses. If its systems run on AWS, Google Cloud, or Microsoft, its provider is one of Anthropic's cloud partners for Claude, and he can report that to the chief technology officer.